**Q: Huge research folder. How do I keep Claude Cowork from heading off in the wrong direction?**

Ask to see its plan first. In its tips for turning a folder of research into a synthesized brief, Anthropic's Claude Cowork product guide recommends that, if the folder is large, you ask Claude Cowork to share its plan before diving in. The reason the guide gives is that you can then correct course early. This tip is tied specifically to large folders, and it sits alongside two others for research briefs: tell Claude Cowork the reader and the decision the brief should support, and request citations from the start.